Overnight, a podcast platform generates show notes, and its watchdog script abandons any job whose state it doesn't recognize and starts a fresh one. The logs show it discarding jobs marked `rescheduling`. In Claude Managed Agents, that session status means the session is (re)scheduling after a retryable error and is ready to be picked up by the orchestration system. A session is a stateful interaction with an agent, and `rescheduling` leads to `running` in its lifecycle:

```
rescheduling -> running <-> idle -> terminated
```

The status for a session that has ended and become unusable is `terminated`. The developer changes the watchdog to count `rescheduling` as a job still in play and to keep watching it until the status changes.